**For an eval, I'd like to create one Claude message thread and fire five different follow-ups from the same response id. Workable?**

Not from one id. Message threads (beta on the Claude API) are append-only, and each response `id` can be continued only once. After that, the next request must use the thread's latest response `id`. To get five branches, start a separate thread for each: a create request with `"thread": {"type": "create"}`, the full conversation, `system`, and `tools`.

The same route applies when you edit an earlier message, or when a variant changes a create-only field (`system`, `tools`) or a fixed field such as `model`. Send the full conversation in a new create request with the new values, then continue from the response `id` that it returns.